**Our reviewers want to see Claude agent changes before they land. Is there an infrastructure-as-code route?** *Our platform team ships infrastructure changes through a reviewed Terraform plan, and they'd like our Anthropic setup to follow suit.*

There is: the Anthropic Terraform provider, currently in beta. It describes Claude Platform resources as code, so a change to one of them follows the review, plan, and apply workflow that your team already runs for other infrastructure. Someone edits the configuration, colleagues review it, `terraform plan` shows the proposed changes, and `terraform apply` carries them out. A Claude Managed Agents agent, for example, is declared as an `anthropic_beta_agent` resource, and the environment where its tools run is an `anthropic_beta_environment` resource. During the beta, resource types and their arguments can change.